**Blocking icon, preview, and widget fetches in Claude Desktop on 3P**

Connector and website icons, interactive artifact previews, and the interactive widgets that connectors display (MCP Apps) all involve fetches by Claude Desktop on third-party (3P). Previews render in a sandboxed iframe, and MCP Apps render in sandboxed iframes of their own. The app groups these features as non-essential services and leaves them on by default. An administrator who wants all three kinds of fetch blocked changes one key in managed configuration: `disableNonessentialServices`, from its default of `false` to `true`.